Kwame's team keeps keys in a secrets vault, and a small shell command fetches one whenever Claude Code needs it. That command is configured in the `apiKeyHelper` setting. Today his session stops with:

```text
Your apiKeyHelper script is failing · This usually means you need to re-authenticate with your provider · Run /status to see the script's error output
```

Claude Code ran the command and got no key back. The request then reached the API with a placeholder credential, and the API rejected it with `401`. Kwame doesn't have to guess at the cause, because a panel in the terminal shows which of three things happened: the command exited with an error or timed out, it printed nothing to stdout, or it printed something besides the key, such as a login banner or a log line.